An identity administrator named Olu receives a short request: "Please let the data engineering group log in to our Claude Code server with single sign-on." He has the new-application form open and needs to know the application type and where logins should return.

The server is a Claude apps gateway, and it needs one registration in Olu's identity provider (IdP). He creates a confidential OAuth/OpenID Connect (OIDC) web application and gives it a single redirect URI, replacing `<gateway>` with the gateway's hostname:

```
https://<gateway>/oauth/callback
```

No other redirect URI is registered. Olu then assigns the application to the users or groups who should have gateway access, which here means the data engineering group. The gateway authenticates to the IdP with this registration's client secret, or with a certificate uploaded to the registration if the IdP uses certificate credentials instead.